Failed sign-ins in an identity provider's log can be declined automatic tries from Claude Desktop. The app attempts a no-click sign-in to a managed MCP server at startup, and attempts it again whenever an access token runs out and no refresh token exists. Following an unsuccessful attempt, the pause before a retry lasts as long as four hours. This behavior belongs to the **Auto-connect** switch (`oauth.autoConnect`), which uses the Windows account in version 20.10192.0 or later.